**I'd like to keep my `tools` array empty for a simple report generator. Since the skill already knows how to make spreadsheets, can I skip tools entirely?**

An empty `tools` array won't work with Agent Skills on the Claude Messages API. A skill is a set of instructions and files, and it gets executed by code execution inside the container. Listing `xlsx` under `container.skills` only makes the skill available there; the code execution tool is what runs it. Every request therefore carries both pieces, as in this Python fragment:

```python
container={"skills": [{"type": "anthropic", "skill_id": "xlsx", "version": "latest"}]},
tools=[{"type": "code_execution_20260521", "name": "code_execution"}],
```

Use that exact tool type, `code_execution_20260521`, with the name `code_execution`. No beta header is involved; both go straight into `client.messages.create(...)`.